**Aren't AI agents just scripted automation with a language model bolted on?**

No, not as Anthropic describes them in its guide "Building Effective AI Agents." Traditional automation, the guide explains, requires rigid prewritten scripts in which every step is mapped in advance. An agent instead assesses a task, chooses appropriate tools, tries approaches, evaluates the results and adjusts its strategy as needed. Anthropic compares this to the way a skilled employee tackles an unfamiliar project. The difference lies in when the steps get decided: a script has them fixed beforehand, while an agent works them out as the task proceeds.